Claude Duet for Mac has three requirements. The computer must be a Mac with Apple silicon running macOS 26.5 or later. The account must be on a supported plan (Pro, Max, Ultra, Team, or Enterprise in the private beta), and on Team and Enterprise plans Claude Duet must be turned on for the organization. The user must also be in a country where Claude Duet is available. People on other Macs use Claude Duet at claude.ai/duet.